**The Claude Cowork Sales plugin at Anthropic: skills that run on a schedule**

Anthropic's sales team works with a plugin built by Jared Sires, a former account executive who became product manager of the company's go-to-market (GTM) team. Sires builds his tools with Claude Code and ships them through Claude Cowork, packaging skills and MCP connectors into a plugin that anyone can install in minutes. His work was profiled on June 5, 2026, in "How one Anthropic seller rebuilt his team's workflows with Claude Code," an article in Anthropic's "How Anthropic uses Claude" series.

The Sales plugin holds more than 20 skills wired into the tools that the sellers already use: Salesforce, Intercom, Gong, Google Calendar, Gmail, Google Drive and BigQuery. Two skills anchor it. The first, /customer-context, pulls a 360-degree account view across those tools in about 90 seconds. The second, /pipeline-management, surfaces at-risk deals, forecasting guidance and progression recommendations.

Reps do not have to start every skill by hand. The plugin integrates with the scheduling feature in Cowork, which lets a rep queue skills so that they run automatically.

Sires described the result in terms of how sellers spend their time. "Our sales people can get back to having meaningful conversations instead of going to update all these different applications," he said. According to the article, roughly 80 percent of Anthropic's sales organization was using the plugin within months of its launch, and the remaining 20 percent were largely new hires.